**Is there a way to limit tokens across a whole agent loop on the Claude API, and is it a guaranteed ceiling?**

There is, and it isn't a guarantee. A task budget is one allowance of tokens shared by every request in an agent loop. It counts thinking, tool calls, tool results and text. The budget is not deterministically enforced: it acts as a signal, and the model paces its work to what remains. Be careful about setting it low, because too tight a budget can make the model stop early or skip steps. The hard stop on tokens is `max_tokens`, which the API enforces, but that cap applies to a given turn and not to the whole loop.